Every uncached input token sent to the Claude API adds to time to first token (TTFT), the delay before output begins. A document-analysis tool that sends the same long manual with each question pays that delay repeatedly unless the manual is part of a cached prefix. Once it is, each call that reads the cache skips reprocessing it, and caching more of the prompt saves more time. The feature responsible is prompt caching, which is placed in a request with `cache_control` markers.